A newsroom developer runs a Model Context Protocol (MCP) server that shares article drafts with an AI assistant. Two things keep happening during the day: new drafts appear, and existing drafts get edited. She wants to tell clients which of those events her server can announce.

Drafts shared this way are MCP resources, and in the 2026-07-28 specification the `resources` capability has one optional feature for each event. `listChanged` states whether the server emits notifications when the list of available resources changes, which matches a new draft appearing. `subscribe` states whether it supports resource-specific update notifications, for resources that a client requested through `subscriptions/listen` with the `resourceSubscriptions` filter, which matches an edit.

To advertise both, she declares:

```json
{
  "capabilities": {
    "resources": {
      "listChanged": true,
      "subscribe": true
    }
  }
}
```